# Questions and answers about Claude Desktop features

These answers concern Claude Desktop, Anthropic's desktop app for Claude.

**A coworker mentioned "quick entry." Which product does it belong to?**
Quick entry is a feature of Claude Desktop on Mac. The Claude Help Center explains it in "Use quick entry with Claude Desktop on Mac," which appears among the general articles about the app.

**I have a Windows PC. Is the quick entry article written for me?**
That article is about the Mac version of Claude Desktop, as its title says. Claude Desktop itself can be deployed on Windows and on macOS, and each operating system has a deployment guide of its own in the Help Center.

**Does Claude Desktop work with an MCP server that I run locally?**
Yes. MCP (Model Context Protocol) is an open standard, and local MCP servers can be used with Claude Desktop. The introductory article is "Getting Started with Local MCP Servers on Claude Desktop."

**Where are these topics in the Help Center?**
The Claude Desktop collection is divided into two groups. "General" holds installation, the Windows and macOS deployment guides, and quick entry on Mac, among other articles. "Desktop extensions" is the group that includes the article on local MCP servers, so a reader looking for local MCP help should check there rather than under "General."